# From a token budget to an effort level

The Claude Messages API has two ways to govern how deeply a model reasons before it answers. Extended thinking uses a number, `budget_tokens`, and Claude thinks at the start of every assistant turn. Adaptive thinking uses a level, `output_config.effort`, and Claude thinks when the request calls for it. Claude Sonnet 4.6 accepts both modes, although extended thinking is deprecated there.

Converting a request takes three edits: the budget is deleted, the type becomes `"adaptive"`, and an effort level is added. A Python call that used to pass `thinking={"type": "enabled", "budget_tokens": 10000}` ends up like this:

```python
import anthropic

client = anthropic.Anthropic()

response = client.messages.create(
    model="claude-sonnet-4-6",
    max_tokens=16000,
    thinking={"type": "adaptive"},
    output_config={"effort": "high"},
    messages=[{"role": "user", "content": "Is 2027 a prime number?"}],
)

for block in response.content:
    if block.type == "text":
        print(block.text)
```

The pairing of 10000 with `"high"` is only an example and should not be read as a conversion rate. An old budget is not to be translated into a level. The starting point is the recommended effort level for the model in use, and the final choice comes from comparing levels on the application's own evaluations.

The loop at the end checks each block's type. Because an adaptive response from Claude Sonnet 4.6 may arrive without any thinking block, code that assumes one is always present has to be rewritten to select content this way.

One limit still needs attention after the budget is gone. `max_tokens` must be large enough for the thinking and the answer together. A `stop_reason` of `max_tokens` signals that the room ran out, and the two remedies are a higher `max_tokens` or a lower effort level.